"Show me everything from Tuesday" is the request at a tide-and-surf forecast app, meaning the day an Anthropic employee actually opened some content. The developer bucketed entries by the moment his poller first saw them, and a late-night view landed on Wednesday.

Access Transparency events, the `anthropic_access` activities on Claude Platform's Compliance API Activity Feed, carry two RFC 3339 strings:

```json
{
  "created_at": "2026-06-08T17:12:09.812446Z",
  "accessed_at": "2026-06-08T17:12:06.478035Z"
}
```

`accessed_at` is when the access occurred, so it is the value to bucket by. `created_at` is when Anthropic recorded the event. Arrival in the feed is a third moment: an event usually becomes visible shortly after `created_at` but can lag, and `accessed_at` might be earlier than that appearance. A report run just after midnight may therefore miss a late event for the previous day.